# How to add, list and change session resources with the Anthropic Go SDK

The Anthropic Go SDK (anthropic-sdk-go) manages the resources of a session through the beta service `client.Beta.Sessions.Resources`. Its five methods split into two groups, depending on which ID you pass after the context. In the snippets, `client` is an SDK client, `ctx` is a `context.Context`, and each params variable has already been filled in.

**1. Add a file resource.** Call `Add` with the session ID. This service has no `New` method.

```go
// addParams is an anthropic.BetaSessionResourceAddParams
file, err := client.Beta.Sessions.Resources.Add(ctx, sessionID, addParams)
```

The request is POST /v1/sessions/{session_id}/resources, and `file` is an `*anthropic.BetaManagedAgentsFileResource`.

**2. List what the session holds.** `List` also takes the session ID, and it sends GET to the same path.

```go
// listParams is an anthropic.BetaSessionResourceListParams
page, err := client.Beta.Sessions.Resources.List(ctx, sessionID, listParams)
```

Here `page` has the type `*pagination.PageCursor[anthropic.BetaManagedAgentsSessionResourceUnion]`.

**3. Read, update or remove one resource.** Switch to the resource ID. `Get`, `Update` and `Delete` accept `resourceID` as their single positional ID, even though their path, /v1/sessions/{session_id}/resources/{resource_id}, names the session as well.

```go
got, err := client.Beta.Sessions.Resources.Get(ctx, resourceID, getParams)
updated, err := client.Beta.Sessions.Resources.Update(ctx, resourceID, updateParams)
deleted, err := client.Beta.Sessions.Resources.Delete(ctx, resourceID, deleteParams)
```

| Method | HTTP verb | Params type | Result |
|---|---|---|---|
| `Get` | GET | `anthropic.BetaSessionResourceGetParams` | `*anthropic.BetaSessionResourceGetResponseUnion` |
| `Update` | POST | `anthropic.BetaSessionResourceUpdateParams` | `*anthropic.BetaSessionResourceUpdateResponseUnion` |
| `Delete` | DELETE | `anthropic.BetaSessionResourceDeleteParams` | `*anthropic.BetaManagedAgentsDeleteSessionResource` |

Each method returns its own type, so the value from `Add` and the value from `Get` need separate variables.